Access to Claude Mythos 5.2 is restricted. Only organizations verified through Anthropic's verification programs can use it, and the Cyber Verification Program is one example of such a program. In capabilities, Claude Mythos 5.2 is the same as Claude Fable 5.2, the most capable model that Anthropic opens to all customers. Its model ID on Claude Platform is `claude-mythos-5-2`.